An administrator is preparing a list of forty new hires who should get the Claude pane in PowerPoint and Word. All of them have Microsoft 365 logins, and he wonders whether that is enough for them to start chatting.

One more thing must be in place. Claude for Microsoft 365, the Office add-in in early access in Claude for Government, signs users in to their Claude for Government accounts, so those accounts have to exist. Each user needs two things set up in Claude for Government: a routing rule that covers them, and a seat tier with at least one model enabled.

The agency's Claude for Government administrators handle both. The Microsoft 365 administrator should send them the list of new hires and get confirmation before deploying the add-in's manifest, the small XML file that tells Office where to load the add-in from.